**Q: I'm still learning matplotlib. How does Anthropic's data-visualization skill show the average and the middle value on a histogram?**

**A:** The histogram pattern in this skill, part of the Data Analyst plugin in anthropics/knowledge-work-plugins, calls `ax.hist` with `bins=30`, white edges and `alpha=0.8`. It overlays dashed vertical lines with `ax.axvline`, red for the mean and green for the median, and shows each value in the legend. The bar color, `PALETTE_CATEGORICAL[0]`, is `'#4C72B0'`.

```python
ax.hist(df['value'], bins=30, color=PALETTE_CATEGORICAL[0], edgecolor='white', alpha=0.8)

mean_val = df['value'].mean()
median_val = df['value'].median()
ax.axvline(mean_val, color='red', linestyle='--', linewidth=1.5, label=f'Mean: {mean_val:,.1f}')
ax.axvline(median_val, color='green', linestyle='--', linewidth=1.5, label=f'Median: {median_val:,.1f}')
ax.legend()
```